By day a developer maintains a freight-tracking dashboard; by night he tinkers with a crossword-clue generator. He wants separate `ant` CLI sign-ins for the two and is hunting for a setup step to run beforehand.

None is needed. The CLI stores each sign-in under a profile, and naming one that doesn't exist creates it:

```bash
ant auth login --profile work
```

The command also makes `work` the active profile. Naming a profile through the `ANTHROPIC_PROFILE` environment variable at sign-in has the same activating effect.

Any command that names no profile uses the active one, and that includes `ant auth login` itself. Until another profile is made active, it's `default`. So a bare `ant auth login` that evening would sign in under `work`. To return to his crossword setup on `default`, he first runs `ant profile activate default`.